Code that reads Claude API list results one page at a time, and decides for itself when to request the following page, uses manual pagination in the Anthropic C# SDK. This loop prints each message batch on the current page, stops when no pages remain, and otherwise moves forward:

```csharp
var page = await client.Messages.Batches.List();
while (true)
{
    foreach (var item in page.Items)
    {
        Console.WriteLine(item);
    }
    if (!page.HasNext())
    {
        break;
    }
    page = await page.Next();
}
```

Those three steps correspond to the `Items` property, `HasNext()` and `Next()`.